**Q: Customers have written some lovely reviews. Would the merchant agent from anthropics/commerce-agents work that praise into my product description as a selling point?**

Not according to its catalog-listings skill, the set of instructions that governs listing content in Anthropic's repository. The skill treats review snippets, which are part of the listing record, as evidence about the item. It then limits what can be done with them: "a line of review praise stays a review line and does not become a claim in the description." Claude can read the snippets to learn about the item while preparing an edit, but a reviewer's compliment is not to be restated as something the listing itself asserts.